**Planning in one script, executing in another with Claude Code**

Work that spans several steps does not have to fit into a single Claude Code command. A first headless run (using `-p`) can produce a plan, and a second script can carry it out afterward while keeping the whole context of the first. The link between them is the session's ID, found as `session_id` in the JSON output. With that output saved to `/tmp/plan.json`, the second script extracts the ID and hands it to the `--resume` flag:

```bash
claude --resume "$(jq -r .session_id /tmp/plan.json)"
```